A pharmacy-school flashcard app generates quiz questions through the Claude API, and now and then one request stalls while students stare at a spinner. The developer notices that trying again by hand usually returns quickly. That habit can be automated as a hedged request: at a chosen deadline, the application starts a second attempt and keeps whichever of the two finishes first. Generating a question is harmless to repeat, so it qualifies. The app's other agent, which emails results to instructors, does not, because both attempts might send the message. Hedging is only for operations that are safe to run twice. It also costs money, since each task that reaches the deadline pays for a second attempt, or less if the slower one is cancelled.